**Q: Our Zoom Windows app has streaming permission but not recording permission. I'm guessing we just swap the start call and the subscription code stays as is?**

That guess holds. In the Zoom Windows Meeting SDK, an app with streaming permission instead of recording permission gets an `IMeetingLiveStreamController` and calls `StartRawLiveStream()` in place of `StartRawRecording()`. The raw video capture guide in the Zoom plugin (Anthropic's knowledge-work-plugins repository) notes that the same subscription process applies afterward.

```cpp
IMeetingLiveStreamController* streamCtrl = meetingService->GetMeetingLiveStreamController();

SDKError err = streamCtrl->StartRawLiveStream();
if (err != SDKERR_SUCCESS) {
    std::cerr << "[VIDEO] StartRawLiveStream failed: " << err << std::endl;
    return;
}
```